Samsung SDS, LG CNS, Megazone Cloud and SK AX were the four Korean companies on Anthropic's first list of Claude resellers. The Japanese side of that list held five names: Serverworks, Nomura Research Institute (NRI), NEC Corporation, KDDI iret and Classmethod. Together these nine companies were the initial partners when Anthropic announced its reseller program for the Claude Partner Network.